**Three TRES Finance reports that need more than the standard export parameters**

The tres-report-create skill, part of the TRES Finance plugin for Claude Code, generates reports by sending GraphQL queries through the tres-mcp MCP server. Every ordinary export carries four parameters: `exportFormat`, `exportName`, `currency` and `outputFormat`. The skill singles out three reports for which these are not enough, and each of the three fails in its own way when its extra requirement is skipped.

| `exportFormat` | Trigger query | Extra requirement | Result without it |
|---|---|---|---|
| `ROLLUP_BREAKDOWN` | `transaction` | `identifier_In: [String]`, the rollup parent hashes to decompose | The report is empty |
| `COST_BASIS_INVENTORY` | `transaction` | Exactly one asset-class id in `children_Asset_AssetClass_In: [String]` | The report finishes with `status: ERROR` |
| `ARCHIVED_BALANCES` | `organizationBalance` | An existing commit snapshot for the target date | The report stays pending |

The first two requirements are filters added to the query. `COST_BASIS_INVENTORY` has the tighter rule: supplying several asset classes fails just as supplying none does, with the message "must select exactly one asset class". It also accepts an optional `children_BelongsTo_In: [String]` holding at most one value. The skill stresses that this report goes through `transaction` and not through `organizationBalance`.

The third requirement concerns data rather than arguments, because the commit snapshot must already exist for the date requested. For arbitrary dates the skill prefers `HISTORICAL_BALANCE`, also called Time Capsule, over `ARCHIVED_BALANCES`.